Writing the retry rules for a library-catalog chatbot's provisioning job, a developer has to decide which failed "create workspace with our bucket" calls are safe to send a second time.

The error code decides. When an Admin API Create Workspace request includes customer-owned storage under Enterprise Frontier Safeguards (EFS, in beta), two codes call for opposite handling:

| Error code | Does the workspace exist? | Action |
| --- | --- | --- |
| `authorization_check_unavailable` | No | Wait the number of seconds in the `Retry-After` header, then send the request again. |
| `workspace_created_incomplete` | Yes | Don't send the request again. |

The job therefore branches on the code. For the first, it reads `Retry-After`, pauses for that many seconds and resubmits the same `inference_data_privacy` settings naming the Amazon S3 bucket. For the second, it stops and flags the existing workspace for troubleshooting.